Samir's company collects telemetry from Claude Code using `OTEL_*` environment variables. Odd traces kept appearing in that collector: whenever Claude started Samir's instrumented order service to test it, the service reported to the same place. He had wrapped his start script to clear those variables first.

Claude Code 2.1.128, released May 4, 2026, changed this at the root. Subprocesses, namely Bash, hooks, MCP servers, and LSP (language) servers, stopped inheriting `OTEL_*` environment variables. As a result, apps instrumented with OpenTelemetry (OTEL) and run through the Bash tool no longer picked up the CLI's own OTLP endpoint, the address where telemetry is sent. On 2.1.128 or later, Samir can remove his wrapper. Any hook or MCP server that counted on inheriting those variables stopped receiving them in the same release.